Adaptive thinking is the mode to select on any Claude model that accepts it, and that includes a model that also accepts extended thinking, the deprecated mode with a fixed `budget_tokens` value. Support for both modes is no reason to keep the budget. A developer who wants control over how deeply such a model reasons, and over what the reasoning costs, adjusts the effort setting in place of a token budget.